Thinking blocks, the parts of a Claude API response that hold Claude's reasoning, cause a 400 error when they are sent back in certain ways. Editing, reordering, or dropping part of a run of blocks is one. Placing a thinking block in a `user` message is another. Setting `cache_control` on a thinking block fails in the same manner, and so does a request that ends with a thinking block.